# One-way streets: the direction of reasoning between Claude models

When a Claude API conversation changes models, a *model check* decides whether the new model can read the thinking blocks already in the history. Unreadable blocks are left out of that request as `model_binding_mismatch`, the request returns 200, and the client's `messages` array is untouched. These rules are the same on every platform that offers both models.

Readability is usually not symmetric. Take Claude Haiku 5.5 and Claude Sonnet 5.5: Sonnet reads Haiku's blocks, but Haiku does not read Sonnet's.

The 5.6 pair has the same shape. Claude Opus 5.6 is the only other model that reads Claude Sonnet 5.6's blocks, and no other model reads Claude Opus 5.6's, not even Claude Fable 5.2 or Claude Mythos 5.2. Sonnet 5.6 to Opus 5.6 is therefore the single move away from either model that keeps the reasoning.

Claude Fable 5.2 and Claude Mythos 5.2 are the symmetric case, since each reads the other. Both also accept blocks from Claude Fable 5.1, Claude Mythos 5.1, Claude Fable 5, Claude Mythos 5, Claude Opus 5.5, Claude Opus 5, Claude Sonnet 5.5, Claude Haiku 5.5 and earlier Opus, Sonnet and Haiku models, which makes each such arrival an upgrade.

Leaving them for an older model is a downgrade. No earlier-released model reads their blocks, so a move to Claude Fable 5.1, Claude Opus 5.5 or a refusal-fallback model drops them, with a 200 whether `prefix_mismatch_behavior` is `"error"` or `"drop_block"`. On 2026-11-25 on the Claude API, Claude Fable 5.1, Opus 5.5, Sonnet 5.5, Haiku 5.5 and Opus 5 each dropped Claude Fable 5.2's blocks.